Not every lawyer is registered for US patent work, so a non-lawyer seeking help on possible blocking patents needs a registered patent attorney or patent agent and can check the directory kept by the USPTO Office of Enrollment and Discipline. Outside the United States, the place to look is the relevant patent office register, such as that of the EPO or the UK IPO. This guidance on finding qualified counsel appears in the non-lawyer gate of `/ip-legal:fto-triage`, the freedom-to-operate triage skill of the ip-legal plugin in Anthropic's claude-for-legal repository.